`runner_pool_restricted` rejects everything a Claude Tag Terraform apply would have changed on that resource, so unrelated edits to it aren't stored either. The trigger is any apply that would change or clear a restricted runner pool's ID, including a first apply and an apply of `settings = {}`. After an organization owner moves a channel or workspace onto such a pool, applies keep failing until `environment_id` names it. The API is a beta for Claude Enterprise organizations only.